Two children missed the same question, one choosing A and the other B, and a math interventionist must decide whether they need the same help. In the teacher guide of Anthropic's `k12-check-for-understanding` skill (repository `anthropics/k12-teacher-skills`), each distractor, or wrong answer choice, has its own row. The row first states observably what the student did, then classifies it:

```html
<td>[What the student did, observably] — prerequisite gap: [prior-grade content not yet secure]</td>
<td>[What the student did, observably] — on-grade confusion: [which part of this demand]</td>
```

A prerequisite gap names prior-grade content that is not yet secure, and its next step gives the specific prior standard code and the sub-skill to revisit. An on-grade confusion names which part of the standard's demand is at issue, and its next step is a sub-skill or representation distinct from every other row. The interventionist reads rows A and B separately.